**Continuing a conversation without new settings or a new loop**

After a tool-using agent on the Claude API answers once, the user usually has more to ask. Carrying the reasoning and the fetched records forward requires no extra parameter. The next question is added to the history that the first turn built, and the same loop runs again with the same request. In Anthropic's illustration on `claude-opus-5-6`, Claude then avoids repeating a supplier lookup. That shared history is the `messages` list, extended in Python like this:

```python
def ask(question: str) -> None:
    messages.append({"role": "user", "content": question})
    ...  # unchanged tool loop
```